Rewriting a product title, completing missing attributes, correcting a category, describing a photo to add, applying material that staff paste in, and auditing or bulk-fixing content across many listings all count as listing-content work in Anthropic's anthropics/commerce-agents repository. Questions about how a listing is performing fall outside that work. The merchant agent, built on Claude for back-office staff, handles the content tasks through a skill named `catalog-listings`, defined in `merchant-agent/skills/catalog-listings/SKILL.md`.